On Monday, a supervisor at a film post-production house changed Claude's instructions and model for a Slack channel in claude.ai. By Wednesday, the instructions were back to the old text and the model choice had vanished. The developer suspects a sync bug.

Terraform did what it does for Claude Tag, whose API is in beta for Claude Enterprise organizations only. The next apply reverts changes made in claude.ai or Slack to `enabled`, `instructions`, `model`, `environment_id` and `guest_policy`. The channel's configuration explains both outcomes:

```hcl
settings = {
  enabled      = true
  instructions = var.instructions
}
```

`instructions` is declared, so the apply restored the declared value. `model` is left out, so the apply cleared it, and the channel now inherits it. To make the supervisor's choices last, the developer can write them into `settings`, or list a setting under `ignore_changes` in the resource's `lifecycle` block.